The brief-section-drafter skill in Anthropic's claude-for-legal repository (litigation-legal plugin) includes a warning that Claude gives to users whose configured Role is Non-lawyer before a brief is filed. It begins: "Filing a brief has legal consequences — it becomes the record, binds the client on arguments and facts asserted, and a Rule 11 / equivalent certification attaches to signature." The warning then asks whether the user has reviewed the draft with an attorney.